Thariq Shihipar's example prompt for implementation notes appears in his July 6, 2026 field guide to Claude Fable 5: "Keep an implementation-notes.md file. If you hit an edge case that forces you to deviate from the plan, pick the conservative option, log it under 'Deviations', and keep going." The instruction gives the agent three steps for a forced departure from the plan: choose conservatively, record the choice, and continue working.